**`platform_api_key_updated`**

`platform_api_key_updated` is an activity type in the Claude Compliance API feed, `GET /v1/compliance/activities`, recording that an API key was updated. The tagged ID of the key is in `api_key_id`. An optional `updates` array describes the changes, and each of its entries has three fields:

- `type`: the API key field that changed, one of "name", "status", "workspace" or "unspecified"
- `previous_value`: a string
- `current_value`: a string

```
GET /v1/compliance/activities?activity_types[]=platform_api_key_updated
```